To see only what happened with Smart Reports, plugins or Claude projects, an organization filters its compliance activity feed by type. Smart Reports events carry names such as `claude_insights_report_viewed`, plugin events names such as `claude_plugin_enabled`, and project events names such as `claude_project_deleted`. Those names go in the `activity_types[]` array on the Compliance API call `GET /v1/compliance/activities`. One request either includes types this way or excludes them with `exclude_activity_types[]`, because the two filters cannot be combined.